An agent designed around a fixed thinking budget, an effort setting, and thinking between tool calls can run on one of the two 4.5 models that lack adaptive thinking but not fully on the other. Each of them thinks between tool calls once `interleaved-thinking-2025-05-14`, a beta, is sent, and each takes `budget_tokens` through the deprecated extended thinking setting. Only Claude Opus 4.5 combines effort with that budget. On Claude Haiku 4.5, effort isn't supported on Claude Platform.